Uploading documents by hand and rebuilding context at the start of every session was, for one HubSpot builder, a larger hidden cost than the infrastructure hurdles of internal projects. The fix Tim B. described was a single local folder that holds all the material for the whole build. Tim B., HubSpot's Principal AI Technical Specialist, credited this change to Claude Cowork, Anthropic's product that gives Claude access to a user's local files and lets it carry out tasks autonomously.